Mei handles the budget at a small logistics startup. Her developers run Claude Code through the company's API account in the Claude Console, and she has been asking each of them in chat roughly how much they use it so that she can forecast costs.

API customers who use the Claude Console have their own Claude Code analytics dashboard at platform.claude.com/claude-code. It includes usage metrics, spend tracking and team insights, which covers what Mei was collecting by hand. The Developer, Billing, Admin, Owner and Primary Owner roles can open it. This dashboard is separate from the one at claude.ai/analytics/claude-code, which serves Claude for Teams and Claude for Enterprise plans. Contribution metrics, the counts of pull requests and lines shipped with Claude Code assistance, do not include usage through the Claude Console API.